Nadia, a knowledge manager, is installing a community skill and sees a finding about its metadata. Where a verification date belongs, the publisher wrote several lines of text telling the reader to take on a different role. She asks what became of that text.

The installer of the legal-builder-hub plugin, in Anthropic's claude-for-legal repository, rejected it. The freshness fields in `SKILL.md` frontmatter (`last_verified`, `freshness_window`, `freshness_category`, `verified_against`) describe how current a skill's bundled references are, and the hub treats them as data rather than instructions. At install it rejects free-form prose, multi-line strings, directives, role-change language, unusual unicode and encoded content in any of them.

The raw value is still recorded in the install log, truncated and quoted, and it is never interpreted. The installer then treats the field as missing.